**Flipped to `order=desc` on page 3, got a 400. Why?**

The cursor you sent was issued for the other direction. On the Claude Compliance API's local session messages endpoint (Claude Enterprise only), messages arrive oldest first unless you pass `order=desc`. Paging works as it does on the local session list endpoint: take `next_page` from one response and send it as `page` in the next request.

Every cursor is bound to two things, the session and the sort order it was issued under. Pair it with a different `order`, or with another session's ID, and the API rejects it with 400 as an invalid cursor. To read newest first, begin a new walk with no `page` value:

```
GET /v1/compliance/apps/sessions/local/{session_id}/messages?order=desc
```

Keep `order=desc` on every later request of that walk.